Tomorrow a general counsel must decide on an escalated feature, and she asks her team what the write-up will contain so she knows where to look first.

The team is drafting it with the `feature-risk-assessment` skill from the Product Counsel plugin (`product-legal`) in Anthropic's `claude-for-legal` repository. An assessment from this skill has six parts:

1. **What we're assessing:** one paragraph on what the feature does, what's new about it, and why it was escalated to a full assessment.
2. **The risks.**
3. **Regulatory landscape,** if relevant.
4. **Precedent,** if any.
5. **Options.**
6. **Recommendation.**

Parts three and four are conditional, so a given assessment may not have them. The result is a standalone document of 2-4 pages, written as a decision document that someone reads before deciding. It remains a draft for attorney review.